Before a shopper's question reaches Claude, a chat widget sold to car dealerships pastes the vendor's lead-scoring notes above it. The shopper never sees them on screen, so the developer thinks of them as hidden. Now a dealer group is supplying its own storage for safety data.

Those notes would be visible to the dealer group. With Enterprise Frontier Safeguards (EFS) on Claude Platform, a customer who holds the bucket can read its Transcripts, the readable copies of prompts and responses delivered for requests that lead to a Safety Case. Transcripts show Claude's responses, tool calls with their results, and user messages, including text that the vendor adds to them. Moving the notes to the system prompt keeps them out of Transcripts on Claude Platform, but a bucket holder who sends requests might still infer them. If the notes must stay private, the vendor should hold the bucket.